Amir owns his company's Claude organization and wants old Slack conversations with Claude cleared out automatically, without touching anyone's chats or projects.

Claude Tag has its own setting for this, **Retention period for Claude Tag sessions**, which requires the Enterprise plan. It sits in the **Data retention** section of **Organization settings > Data and privacy**, is separate from the other retention periods there, and can delete only Claude Tag sessions and sessions they start.

Amir selects **Days** in the row's unit menu, enters a number from 30 to 36,500, clicks **Apply changes**, and then clicks **Confirm changes**. An Owner can do this, as can a member whose custom role sets **Privacy** to **Can manage**. Sessions already past the period are included, no channel or person can be exempted, deleted sessions can't be recovered, and people aren't notified.